**One of my developers signed in to our Claude apps gateway, but her requests return `API Error: 400 you aren't in a group that can use this gateway. Ask your administrator to add you to one`. I'm the administrator. What do I change?**

This error means all of your upstreams have a `groups` list and her session carries none of the groups named in them.

You have three options. Add her to one of the listed groups in your identity provider (IdP); the gateway picks up the change at her next token refresh. Or place an upstream without `groups` last in the list, so it serves everyone the others don't match. If the IdP left groups out but returns them from its userinfo endpoint, set `oidc.userinfo_fallback: true` in `gateway.yaml`.